Financial Datasets, a plugin listed in the Claude marketplace, has seven tools that concern ownership and holdings:

```
get_beneficial_owners
get_beneficial_ownership
get_insider_ownership
get_insider_trades
get_institutional_holdings
get_institutional_investors
get_index_fund
```

By name, two relate to beneficial ownership, two to insiders, two to institutions and one to index funds. The plugin's listing describes its ownership coverage as insider and institutional ownership and index fund holdings.